**I want an agent on the Claude API that installs dependencies, crunches some CSV files and then runs our test suite. Is there one Anthropic-provided tool that covers all of that?**

The bash tool (`bash_20250124`) fits all three. It lets Claude request shell commands, which your application runs in its own persistent bash session. It suits four kinds of work:

- **Environment setup:** installing packages and configuring environments, which covers your dependencies.
- **Data processing:** processing files, running analysis scripts and managing datasets, which covers the CSV work.
- **Development workflows:** running builds, tests and development tools, which covers the test suite.
- **System automation:** running scripts, managing files and automating tasks.

Your application executes each command and returns its output, because Claude does not run commands itself.